# Briefing for a team lead: what async tools offer and who operates them

**The problem.** An agent built on Claude sometimes calls a tool that runs for minutes, such as a test run. Until that tool finishes, Claude can't respond to the user or make progress on anything else.

**The feature.** Async tools on the Claude Messages API let the application acknowledge the slow call right away. Claude carries on with its work, and the application sends the tool's real result when it's ready. The feature's status is stable.

**The operating decision.** There are two places to use async tools:

- **Messages API.** Your application runs the tool loop. It performs the work, tracks the running calls and sends the results.
- **Claude Managed Agents.** Anthropic runs the tool loop for you.

**Model coverage on the Messages API.**

| Family | Supported models |
| --- | --- |
| Opus | `claude-opus-5-6`, `claude-opus-5-5`, `claude-opus-5`, `claude-opus-4-8` |
| Sonnet | `claude-sonnet-5-6`, `claude-sonnet-5-5`, `claude-sonnet-5` |
| Haiku | `claude-haiku-5-5` |
| Fable | `claude-fable-5-2`, `claude-fable-5-1`, `claude-fable-5` |
| Mythos | `claude-mythos-5-2`, `claude-mythos-5-1`, `claude-mythos-5` |

Not every platform offers all fourteen. The Claude API supports async tools on each model in the table, while Amazon Bedrock (bedrock-runtime), for example, doesn't list Claude Mythos 5. Confirm the model and the platform as a pair when choosing where the agent will run.